**The `--scope` flag of `claude plugin prune`**

`-s, --scope <scope>` chooses the scope at which Claude Code's `claude plugin prune` command removes auto-installed plugin dependencies that are no longer needed. It accepts three values: `user`, `project`, or `local`. A scope names the settings file that the command writes to. If you omit the flag, pruning happens at `user` scope.

```bash
claude plugin prune --scope project
```